**An unconditional `claude: comments` rule in Claude Approvals**

`claude: comments` means that Claude doesn't approve. It matters because, when a GitHub branch rule requires one approval, Claude's approving review from Claude Approvals can be that approval. To stop Approvals from posting the review, add an unconditional `claude: comments` rule to an enforced root policy file, write it for every path, and set `nested: inherit` on it. A parent policy file can bypass that rule with `nested: bypass`. Approvals is in public beta on Team and Enterprise plans.